**Knowing when a TypeScript SDK stream starts, breaks, is cancelled or finishes**

To log a stream's progress, code needs hooks for its start, its finish and its interruptions. The Anthropic TypeScript SDK's `MessageStream` (from `anthropic.messages.stream()`) has an event for each. An established connection to the Anthropic API triggers the opening event, `connect`. A failure during streaming reaches handlers as an `AnthropicError` through `error`, whereas an abort signal reaches them as an `APIUserAbortError` through `abort`. Nothing fires after the closing event, which is named `end`.

```ts
.on('connect', () => …)
.on('error', (error: AnthropicError) => …)
.on('abort', (error: APIUserAbortError) => …)
.on('end', () => …)
```